Before writing the access rule for a spare-parts lookup assistant on Azure Kubernetes Service (AKS), an engineer wants to know what the login token sent to Anthropic contains. Under Workload Identity Federation (WIF) with Entra Workload Identity, the federation rule sees the v2.0 token that Microsoft Entra returns from the `client_credentials` exchange. Its claims are shaped like those of a managed identity token:

```json
{
  "iss": "https://login.microsoftonline.com/<TENANT_ID>/v2.0",
  "sub": "9f8e7d6c-1a2b-3c4d-5e6f-...",
  "aud": "<APP_ID>",
  "oid": "9f8e7d6c-1a2b-3c4d-5e6f-...",
  "tid": "<TENANT_ID>",
  "azp": "<IDENTITY_CLIENT_ID>",
  "ver": "2.0",
  "exp": 1775527120
}
```

The managed identity's object ID fills both `sub` and `oid`, while its client ID, the same value as `AZURE_CLIENT_ID`, fills `azp`. The client ID in `aud` belongs to the app registration representing the Claude API audience, and `tid` identifies the tenant. Fetching and decoding a token inside a labeled pod confirms the values.